An engineering consultancy wants its analysts moved onto Claude's merged chat-and-agent experience fifty people at a time. Dele, the identity administrator, has been expecting to edit each account by hand.

Custom roles on a Claude Enterprise plan handle this. The new unified Claude experience appears as a role capability named Chat and Cowork unified, and the organization-level setting of the same name must be on as well. Dele's steps are:

1. Open the role in Organization settings > Roles and go to "Capabilities."
2. Turn on Chat and Cowork unified for that role.
3. Assign the role to the analysts who should have access.

For the batches, Dele can sync role membership through SCIM and add members in waves. People with the User, Admin, Owner or Primary Owner role already have access once the organization setting is on.